**Q: MCP over stdio: which stream goes which way? And does the server have to wait to be spoken to?**

With the stdio transport of the Model Context Protocol (MCP), messages from the client go into the server's stdin (standard input). Messages from the server come back on stdout (standard output).

The server does not have to wait. Either side, client or server, can send a message at any time. The server isn't restricted to answering what the client just asked: whenever it has something to send, it writes to stdout, and the client likewise writes to the server's stdin. This arrangement requires both programs to be on the same machine, since the client runs the server as a subprocess.